Installing every required dependency and getting a build of the SDK is the first job for someone who wants to work on Anthropic's Go library. Two commands handle it in the anthropics/anthropic-sdk-go repository: `./scripts/bootstrap` first, followed by `./scripts/lint`. A manual installation of Go is offered as an alternative, and the version that the contributing guide of the Anthropic SDK for Go specifies is 1.25 or later, written there as "go 1.25+".